A new on-call engineer is taking over a shift and wants to know whether the outage she is seeing resembles anything the team has dealt with before. The team records its outages in Datadog as incidents, which are tracked records of service disruptions.

The Datadog connector on Claude's marketplace includes two incident tools: `search_datadog_incidents` and `get_datadog_incident`. They sit alongside the connector's tools for logs, metrics, traces and other telemetry. The connector's stated purpose is to debug and resolve issues using Datadog telemetry, and it works through natural language in Claude. Once it is added from the listing, she can ask Claude about past incidents in plain words during the handover, with those two tools covering the incident records.